At a consulting firm, the Owner of the Claude Enterprise organization, Fatima, has chosen a 30-day limit for chats and a 90-day limit for projects. A consultant asks which number wins when the two conflict, for instance for a conversation held inside a client project.

With custom data retention controls on Enterprise plans, the custom period set for projects supersedes the custom period set for any chats. In Fatima's setup the project figure of 90 days takes precedence over the chat figure of 30 days. The project period counts from when the project was last updated, which includes chat creation and changes to the project knowledge base. When a project reaches the end of that period, it is permanently deleted along with its chats and artifacts.